A small company sells a writing assistant to marketing agencies, and every agency's drafts are generated by Claude through the company's single Anthropic organization. The founder notices that, from Anthropic's side, her own internal testing, one agency's requests and another agency's requests all arrive together under that organization. She wants them distinguishable.

Claude Platform's user profiles fit this need. A user profile lets Anthropic tell one customer's requests apart from the developer's own requests and from those of other customers. The customer can be a person or a company, so a freelance copywriter and a whole agency can each have one. These customers are called end customers: they use Claude through the developer's product or platform.

She creates one profile per end customer with `POST /v1/user_profiles` and sends the returned `uprof_` ID on every request made for that customer.